After an SDK upgrade, Marcus saw the estimated cost of some agent runs rise by about a tenth on tokens while the web search charges held still. He suspected a rounding error and started writing a correction.

No correction is needed, because the Claude Agent SDK models data residency pricing in its estimate. When a response's `usage` reports `inference_geo: "us"`, the SDK multiplies the list price of that response's tokens by 1.1. Per-request fees such as web search are not multiplied, which explains the flat search charges. The behavior requires TypeScript Agent SDK v0.3.239 or later, or Python Agent SDK v0.2.144 or later. Marcus can confirm the cause by checking `inference_geo` in the `usage` of the affected responses. Even with this rule modeled, `total_cost_usd` and `costUSD` remain client-side estimates and are not authoritative billing data.